Anthropic's pdf skill (GitHub repository anthropics/skills) extracts text from scanned PDFs with OCR, optical character recognition. It first converts the PDF to images using `convert_from_path('scanned.pdf')` from pdf2image, then runs `pytesseract.image_to_string(image)` on each page image. The approach requires `pip install pytesseract pdf2image`.

```python
import pytesseract
from pdf2image import convert_from_path

images = convert_from_path('scanned.pdf')

text = ""
for i, image in enumerate(images):
    text += f"Page {i+1}:\n"
    text += pytesseract.image_to_string(image)
    text += "\n\n"

print(text)
```